RSVPify describes itself, in its Claude marketplace listing, as an event operations platform built for organizers who need "simplicity, speed, and powerful automation across the entire event lifecycle." By its own account, the platform spans online invitations, registration, ticketing and check-in. RSVPify says it handles events of every scale between intimate gatherings and large-scale enterprise programs.